The team behind a clothing store's size-advice chatbot swapped in a newer Claude model and changed nothing else. Accuracy on their eval stayed flat, cost per conversation crept up, and someone proposed going back.

The old prompt is a likely suspect. Newer Claude models follow legacy scaffolding, meaning instructions written to steer older models, more literally. A model swap judged under a dated prompt can therefore mis-rank the models and can even add cost. In the harder arm of one measured migration, which used a heavily dated, extended prompt, the upgrade alone moved accuracy barely at all.

Before deciding, the team should run the `prompt-audit` procedure on the chatbot's prompt and check the request parameters against the current Claude API surface. Only a comparison made after that cleanup says which model is better or cheaper for size advice.